**The Cowork Financial analysis and Investment banking plugins**

The Financial analysis plugin for Anthropic's Cowork supports the baseline workflows every finance analyst needs, from market and competitive research to financial modeling and the creation and quality checking of PowerPoint templates. The Investment banking plugin is aimed at deal workflows, including reviewing transaction documents, building comparable company analyses, and preparing pitch materials. Both joined Cowork's pre-built templates on February 24, 2026.